**Our team's Slack channel gets flooded with requests, many of them repeats. How can I set Claude up to sort them?**

Save a triage rule to the channel's memory with Claude Tag. This starter prompt does it:

```text
remember for this channel: when someone tags you on a request, check whether it duplicates something already reported, answer it directly if the answer exists, and otherwise route it to the right owner with a one-line summary. Track recurring themes.
```

The opening words, "remember for this channel", explicitly tell Claude to save the rule, which matters because Claude usually doesn't keep preferences mentioned in passing. The rule covers requests where someone tags Claude, and it asks for a duplicate check, a direct answer where one exists, routing with a short summary otherwise, and tracking of recurring themes.